A brewery's production scheduler calls Claude Sonnet 5.5 for daily plans and Claude Opus 4.7 for quarterly ones, both over Amazon Bedrock's `bedrock-runtime` endpoint. The developer wants to show brewers what Claude is busy with, but a colleague has warned that this endpoint can refuse the needed header.

The feature is thinking titles, short status lines streamed during thinking, and the warning is attached to neither model. `bedrock-runtime` lists titles as beta on the Messages API, with no header-rejection caveat, for:

- Claude Opus 5.6, 5.5, 5, 4.8, and 4.7
- Claude Sonnet 5.6, 5.5, and 5
- Claude Haiku 5.5

The caveat concerns Claude 4.6 and earlier models, which might return a 400 error for the header. For Sonnet 5.5 and Opus 4.7, the scheduler streams each request with `thinking.display` set to `"titles"` and the `thinking-display-titles-2026-12-01` beta header.